**Response time limit for app tools**

An app tool in an MCP App's view has 45 seconds to respond to Claude's call, and the time the user spends on the approval prompt doesn't count. Past the limit, Claude receives an error result stating that the view didn't respond and that the action might have happened. For work that can run longer, have the tool start the work and return immediately, then register a second app tool that reports the outcome.